A new engineering manager has inherited a data warehouse migration whose details are scattered across two repositories, a design doc and an issue tracker. He has installed a plugin for status pages and wants to know what to type first.

With the Project Artifact plugin, he runs the slash command followed by a project name:

```
/project-artifact my-project
```

Here `my-project` stands for whatever name he gives the migration. He then points the plugin at his project sources, such as repos, docs and trackers. The plugin gathers context from them, generates a self-contained HTML status page, and publishes it as a private artifact on claude.ai. He can share it with teammates afterward from the claude.ai viewer.